A plumber spent $1,000 on search ads. They were shown 50,000 times, drew 500 clicks, produced 25 bookings and brought in $4,000. He wants to turn those totals into figures he can compare month to month.

The paid advertising formulas in Anthropic's `performance-report` skill (marketing plugin, knowledge-work-plugins repository) do this. Click-through rate (CTR) is clicks / impressions, giving 1%. Cost per click (CPC) is total spend / clicks, or $2. Cost per mille (CPM) is the cost per 1,000 impressions, or $20. Conversion rate is conversions / clicks, or 5%. Cost per acquisition (CPA) is total spend / conversions, or $40. Return on ad spend (ROAS) is revenue / ad spend, or 4.

The skill applies these definitions to both search and social advertising, and it lists no benchmark ranges for them.